Claude, Anthropic's AI assistant, can be used in two ways according to the claude.com homepage. A person can use it alone, for their own personal use. Alternatively, a user can create a Team account, which exists so that they can collaborate with their teammates. Team is also one of the pricing plans that Anthropic lists for Claude.